**Q: I thought everything in Access Transparency came from a person at Anthropic doing something. Can an automated system ever trigger an event?**

It can trigger exactly one kind. Access Transparency reports to your Compliance API Activity Feed, and its `anthropic_access` events are human views only. The exception is `cmek_preserve`, the record written when Anthropic preserves specific content beyond the standard retention window. That event is written whether a human reviewer or an automated safety pipeline initiated the preservation, because it records that your content's retention state changed.

To list those events:

```bash
curl --fail-with-body -sS -G \
  "https://api.anthropic.com/v1/compliance/activities" \
  --data-urlencode "activity_types[]=cmek_preserve" \
  --data-urlencode "limit=50" \
  -H "x-api-key: $ANTHROPIC_COMPLIANCE_ACCESS_KEY" \
  -H "anthropic-version: 2026-10-21"
```